A saved written answer about a security control in claude.ai can survive, be overwritten, or be deleted when a new attestation goes through for the same control. The structured details have just one outcome in that case, which is replacement. These are the effects on the comment and the fields of a Security posture attestation when someone attests again, and they hold unless the Security posture page refuses the save.